Sam, a support technician, receives two screenshots from developers who can't sign in to Claude Code through the company's Claude apps gateway. One shows a message in Claude Code and the other a message on a web page, and he needs to tell the administrator what to adjust.

From v2.1.274, each sign-in limit has its own message. Claude Code shows `The gateway is limiting sign-in attempts right now` when the `rate_limits.device_authorization` limit on sign-in starts is reached. The gateway's verification page shows `Too many attempts came from your network` when the `rate_limits.device_verify` limit on code submissions is reached.

The administrator can confirm it on the server. For either limit, the gateway logs a `sign-in refused` line naming the setting to change. Both limits count per client IP address, so developers who share an address share the limit.